Tomasz is a freelance web developer who keeps a spreadsheet of what each client job costs him. He uses Claude Code with NVDA and listens for a dollar figure after every reply, but none is ever read out.

In screen reader mode, the opt-in setting that makes Claude Code print plain labeled lines, costs aren't announced per turn. Claude Code announces them in the summary it prints at exit. That summary begins with the label `Cost:` and appears if the account shows costs.

The time for Tomasz to note the figure is therefore when he exits Claude Code at the end of the job. Labels in screen reader mode are searchable, and the printed text stays in the terminal's scrollback, so if he misses the announcement he can search the scrollback for `Cost:` and hear the summary again.